**Scheduling a light review and a deep review**

Running a quick review while a change is under review and a deeper one afterward only makes sense if the quick run is still accurate. Claude Opus 5 meets that condition, because its review accuracy is maintained when effort, the setting for how much it thinks, is lowered. Each pass catches real bugs at a high rate, and most of the extra items it reports are genuine problems instead of false alarms. These two qualities are its high recall and high precision.